The Patrick J. McGovern Foundation evaluated multiple AI models for Grant Guardian, its tool for reviewing nonprofit finances, and chose Claude. Its Claude Enterprise case study names value alignment with Anthropic as one main driver of the decision. The foundation particularly valued Claude's approach to data privacy, since Grant Guardian would be handling confidential financial documents and grant applications from nonprofits.